**Old failures are reproduced, not fixed**

During a same-stack uplift with the code-modernization plugin for Claude Code, anything that fails on the source runtime counts as part of the oracle and is therefore reproduced rather than repaired. The model learns of this when it reads a legacy file, because the read comes with the module's baseline (the test results on the old runtime), the module's standing in the working copy, and the catalog deltas that cite that file. The plugin's live pane delivers all three in its x-ray note.